**Okta as a Workload Identity Federation provider for the Claude API**

Okta works differently from the platform-native providers that Workload Identity Federation (WIF) supports. AWS, Google Cloud and Kubernetes place an identity token inside the workload's runtime, either as a projected file or behind a local metadata endpoint. Okta offers no such token. The workload has to request a signed JSON Web Token (JWT) from Okta's token endpoint and then give that JWT to the Anthropic SDK as its identity token. WIF exchanges the JWT for a short-lived Anthropic access token.